**I opened our EFS bucket hoping to look at a conversation, and I gather the sealed stuff isn't meant for that. Where should I be looking?**

Look for Transcripts. In customer-owned storage for Enterprise Frontier Safeguards (EFS, in beta), a Transcript is a readable copy of a prompt and response, provided for your team to read. Sealed Safety Data holds prompts and responses too, along with model reasoning, but it's encrypted in Anthropic's format, and your team can't read it even though the bucket is yours. On Claude Platform, keeping Transcripts in your bucket is optional, so confirm that the workspace sends them there. Claude Platform on AWS and Claude Models on Google Cloud (Anthropic managed) require your bucket for Transcripts.